Whether a block in Claude Code's auto mode can be lifted depends on which list produced it. A soft block has two ways out, considered in order: a matching `allow` exception, and then a user message that specifically describes the exact action Claude is about to take. Those soft blocks come from `soft_deny`, the second tier. Ahead of it sits a tier that no `allow` entry and no user request can override, and the classifier applies it first. That first of the four precedence tiers is `hard_deny`.